Five turns into a design review on the Claude API, a user uploads a new logo and asks how it compares with the second one shown at the start. The new `user` turn needs only the new picture and the question, since all images from previous turns remain accessible to Claude. What lets the question single out the right logo is a naming habit: a brief text label, such as `Image 1:` or `Image 2:`, placed ahead of every image when it is first added.